A backend developer had a small git script that fired after every checkout and copied his `.env` file into the fresh working copy. After a Claude Desktop update, new Code sessions came up without `.env`.

His script was a `post-checkout` hook, and the sessions were worktree sessions, each with its own git worktree. Claude Desktop v4.16336.0 (2026-11-03) stopped running git's `post-checkout` hook when it makes a worktree. Claude Code's own worktrees don't run that hook either. `pre-commit` and other hooks still run for commits made in the worktree.

The supported replacement is `.worktreeinclude`. Files that git ignores are copied into new worktrees when they are listed there, so his `.worktreeinclude` needs this entry:

```
.env
```